A real-estate listings company runs services in several languages: a PHP storefront, a Go indexer and a new Rust image pipeline. Each team has begun writing its own HTTP wrapper for the Claude API, assuming that Anthropic's libraries cover only Python and TypeScript.

Anthropic publishes SDK repositories on GitHub for eight languages: Python, TypeScript, Java, Go, Ruby, C#, PHP and Rust. All three teams are covered. The repository names are:

```
anthropics/anthropic-sdk-python
anthropics/anthropic-sdk-typescript
anthropics/anthropic-sdk-java
anthropics/anthropic-sdk-go
anthropics/anthropic-sdk-ruby
anthropics/anthropic-sdk-csharp
anthropics/anthropic-sdk-php
anthropics/anthropic-sdk-rust
```

The storefront team wants `anthropic-sdk-php`, the indexer team `anthropic-sdk-go`, and the pipeline team `anthropic-sdk-rust`. For C#, the suffix is spelled out as `-csharp`. A full address takes the form `https://github.com/anthropics/anthropic-sdk-rust`.